Creating a meeting, listing users and fetching recordings for a date range are the tasks that the partner-built Zoom plugin for Claude demonstrates in TypeScript in its OpenAPI reference, in anthropics/knowledge-work-plugins. The meeting body holds `topic`, `type` and `duration`, and the recordings range is given as date strings. Each call below runs on `zoom`, a client created with Zoom Rivet (`@zoom/rivet`), Zoom's official API client library.

```typescript
// Create a meeting
const meeting = await zoom.meetings.create({
  userId: 'me',
  body: {
    topic: 'My Meeting',
    type: 2,
    duration: 60,
  },
});

// List users
const users = await zoom.users.list();

// Get recordings
const recordings = await zoom.cloudRecordings.list({
  userId: 'me',
  from: '2024-01-01',
  to: '2024-01-31',
});
```